# Support Reply: Reusing One Claude Retry Function on Two Clouds

**Ticket.** "Our own code resends refused Claude fast mode requests to a second model. We are adding Claude Models on Google Cloud (Google managed) and Microsoft Foundry. What must change?"

**Reply.**

Start with the `speed` field. In a retry you write yourself, deleting `speed` produces a standard-speed attempt. If the retry uses a credit token, the direction of the change matters, because certain fields have to match: taking `speed` out leaves the token valid, while putting `speed` in does not. Retain `speed` only when you have fast mode on the fallback model, and send any beta it needs.

On Google Cloud (Google managed), remove the `fast-mode-2026-02-01` beta altogether. Fast mode runs there without it. A standard-speed request that still carries it comes back with a 400 error, and your retry is such a request once `speed` is gone.

On Microsoft Foundry, fast mode has model IDs of its own. Point each fallback at a deployment of a different model, and make sure it has no `-fast`.

Both platform rules also hold if you later replace your function with client-side fallback, where the SDK's middleware retries for you. On Google Cloud (Google managed), the middleware would resend the beta on its retry. The speed setting changes form, though: each client-side entry sets `speed` to `null`, not `"standard"`. Server-side fallback, handled by the API, accepts `"standard"` on the entry, or `null` with the `server-side-fallback-2026-07-01` beta.